**Troubleshooting: unexpected prompt cache usage in the Claude API**

Prompt caching in the Claude API reports its activity through two usage fields in the response. `cache_creation_input_tokens` counts tokens written to the cache, and `cache_read_input_tokens` counts tokens read from it. The healthy pattern is a write on the first request, followed by reads of the same number of tokens on follow-up requests.

**Symptom: cache creation tokens show up again on a follow-up request.**
The most direct cause is changed content. The cache is extremely sensitive, and one altered character in the tools or the system prompt invalidates the entire cache for that component. Compare the two requests character by character. Timing is the other thing to check. Cached content lives for 5 minutes by default, a window that refreshes at no extra cost whenever the content is used. If requests arrive further apart than that, a 1-hour duration is available as an opt-in at additional cost.

**Symptom: one response shows both a read and a write.**
This is expected after editing the system prompt while leaving the tools alone. The tools are read from the cache, the new system prompt is written, and only the changed part is processed again.

**Symptom: the system prompt changed, the tools did not, and there is no partial read.**
The tools may be too short. A cache breakpoint, meaning a spot marked with `cache_control`, writes nothing if the content up to that point is under the minimum length. The partial read occurs only when the tools reach that minimum by themselves.